**Partly finished return to an old MCP tunnel CA**

Returning a Claude Enterprise MCP tunnel to its old certificate authority (CA) can leave some proxy, perhaps on an added host, serving a certificate from the newer CA. Before any revocation, you have two choices. Complete the return on every host first, or treat the newer CA as still needed by adding the new CA's fingerprint to the in-use list. On a research preview tunnel in claude.ai, the procedure holds only for release 3.0.0 or later.